**My plan for a Zoom Team Chat bot is to run the OAuth code flow and then post to the chat users endpoint. Sound right?**

That plan describes the user type (Team Chat API), not a bot. The Team Chat get-started guide in the Zoom plugin, in Anthropic's knowledge-work-plugins repository, gives a different sequence for a bot-type integration on the Chatbot API. Request a token from `https://zoom.us/oauth/token` with `grant_type=client_credentials`, then send messages with this call:

```
POST /v2/im/chat/messages
```

You also add a webhook endpoint for interactive events. The guide points to `examples/chatbot-setup.md`, `concepts/webhooks.md` and `references/message-cards.md` for the bot path.